A `rubric` for a Claude Managed Agents (beta) outcome can be produced in two ways when nobody has written one. The rubric is the required set of Markdown criteria that a grader scores the work against. One route is to have Claude analyze a known-good artifact and turn that analysis into criteria. The other is to draft a starter rubric from the task description and tune it afterward. Lacking a rubric at the start is not a reason to leave out the `user.define_outcome` event.